`.claude/rules/` gained support in Claude Code 2.0.64, released December 10, 2025, with details given at https://code.claude.com/docs/en/memory. The release made two other changes alongside it: auto-compacting became instant, and the `/stats` command began showing Claude Code statistics such as the user's favorite model, a usage graph, and a usage streak.